**Decision guide: is AI Fluency for Scientists (beta) the right Claude Academy course for you?**

*Do you fit the audience?* The course is written for people working in the life sciences, at the bench, in computational roles or in clinical ones. Having never used AI is no obstacle.

*Can you spare the time?* Plan on roughly 3 hours for 40 lessons. Lessons last 2 to 7 minutes each, and most of them have you working directly in Claude.

*Do you need a credential?* This course, which is in beta, awards no completion badge. What it offers is a structured way to learn an AI-fluent approach to your work.

*Do its outcomes match what you want to learn?* By the end you should be able to do three things:

- Get help analyzing sensitive data without sharing the data itself.
- Ask for answers you can check, in which the code, assumptions and sources are shown.
- Hand off an entire workflow and test whether the result deserves your trust.

*Does AI help only while you sit with it?* The course explains why: in a chat you direct every step, so time is saved only while you are there. Its lessons on working agentically teach you to hand over the whole workflow and to judge whether you can rely on what comes back.

*Do you wonder whether a newly released model is better for you?* New models appear often, and the course holds that their public scores reveal little about your own work. It has you build a personal benchmark from tasks you care about, so that you can answer the question in minutes.